A game studio's platform runs an agent in a separate sandbox for each partner studio. The developer wants each sandbox to hold a credential that can bill only its own partner, but finds no token to hand over for one of them.

In Linked billing, part of Claude Platform OAuth (beta), that credential is the customer's own OAuth access token, which can bill only that customer. It suits code you don't fully control, since a bug or leak there can't charge anyone else.

One group of customers lacks it: a customer who approved only the deprecated scope has no access token of their own. Check what the partner approved before debugging the token store. Running a sandbox on refreshed customer tokens assumes that **Offline access** is on for the app and that the customer approved `billing:attribution offline_access`.